**Q: Which fields do I set to create an EFS workspace with the Admin API? Our tooling is a mix of Go, Java and PHP.**

For an Enterprise Frontier Safeguards (EFS) workspace on Claude Platform, set both `safeguards_storage` and `transcripts_storage` to your bucket. Add `external_key_id` only if you use a customer-managed key. The SDK spellings differ by language:

| API field | Java | PHP | C#, Go |
| --- | --- | --- | --- |
| `safeguards_storage` | `safeguardsStorage` | `safeguardsStorage` | `SafeguardsStorage` |
| `transcripts_storage` | `transcriptsStorage` | `transcriptsStorage` | `TranscriptsStorage` |
| `external_key_id` | `externalKeyId` | `externalKeyID` | `ExternalKeyID` |

Watch the key field in particular: Java ends it in `Id`, while PHP, C# and Go end it in `ID`.